The CLAUDE.md Management Plugin, found in Anthropic's `claude-plugins-official` repository, is made up of two tools. One is a skill named `claude-md-improver`, whose purpose is keeping CLAUDE.md aligned with the codebase. The other is a command, `/revise-claude-md`, whose purpose is capturing session learnings. The plugin's README describes the pair as "two complementary tools for different purposes."